Luis closed his laptop on a long Claude Code session, came back two hours later and expected the history to have been summarized. It hadn't. Idle compaction, which summarizes a conversation you've stepped away from, runs by default only when every one of these holds:

- The session is an interactive terminal session, the VS Code extension's chat panel, or the desktop app's Code tab running on your machine or over SSH.
- `autoCompactEnabled` is on, and in VS Code and the desktop app `precomputeCompactionEnabled` isn't `false`.
- The conversation is on the one-hour prompt cache TTL.
- Its context has reached the token threshold, 200,000 by default.
- About an hour has passed since the last request, with the computer awake until then.

If his laptop slept during that hour, the last condition failed.